**Writing density in Claude Fable 5.1**

Claude Fable 5.1 writes with few stock phrases and little unexplained jargon. In some cases, however, its prose is denser than that of Claude Fable 5. Density shows up in two ways: sentences run longer, and there are fewer paragraph breaks. This does not affect every response. Developers moving existing prompts from Claude Fable 5 on the Claude API can address it, where it appears, with an instruction against mannered prose, meaning metaphor and flourish used in place of direct statement.